**Just checking before I script this: to fetch, change or remove one service account's membership in a Claude API workspace, I put the service account's ID in the URL and only vary the method, correct?**

Correct. The Claude API's beta organization endpoints address an individual service account workspace member like this:

```
GET    /v1/organizations/workspaces/{workspace_id}/service_accounts/{service_account_id}
POST   /v1/organizations/workspaces/{workspace_id}/service_accounts/{service_account_id}
DELETE /v1/organizations/workspaces/{workspace_id}/service_accounts/{service_account_id}
```

`GET` retrieves the member, `POST` updates it and `DELETE` deletes it. Your script must authenticate with an OAuth access token that has the `org:admin` scope, since all three calls refuse Admin API keys.